When an agent in Claude Managed Agents runs a shell command or edits a file, one of two parties does the work. If the developer's own worker provides and executes the file and bash tools, the environment is of type `self_hosted`. If Anthropic executes them on the session's container, the environment is of type `cloud`. In both arrangements these are prebuilt tools of `agent_toolset_20260401`.